# How to turn on Cowork monitoring and choose what the events contain

Cowork sends no OpenTelemetry (OTel) events until an admin configures an OTLP endpoint, which is the URL of the organization's OpenTelemetry collector. These steps apply to Team and Enterprise plans. Sessions that run on a user's computer also require Claude desktop app version 1.1.4173 or later.

1. Open **Organization settings > Data and privacy** and, under **Monitoring**, find the item for Cowork, such as **Cowork and Cowork in the cloud**.
2. Enter the collector URL in **OTLP endpoint**, for example `https://collector.example.com`, and fill in **OTLP protocol**, **OTLP headers**, and **Resource attributes**.
3. Decide on **Content capture**. This optional field sets the content that events carry in addition to metadata.
4. Save, then start a new Cowork session. Sessions that are already running can keep the old configuration.

Content capture is organized into five categories. Three of them are `userPrompts` for the text of user prompts, `assistantResponses` for the text of model responses, and `toolDetails` for the arguments that tools were called with and related details.

Two defaults affect step 3. If neither of Cowork's content capture settings is configured, current versions of Claude Desktop send metadata only. That metadata still includes `workspace.host_paths`, the paths of the folders that a user connects to a task.

The second default concerns prompts. On Claude Desktop version 1.17377 or later, events that carry user prompt text also carry model response text by default. Leaving `assistantResponses` out of content capture therefore does not remove responses from those events.